To start brand discovery in Claude Cowork, a user types the slash command `/brand-voice:discover-brand`. That feature comes from Tribe AI's Brand Voice plugin, built as a Cowork launch partner. Anyone looking for the code will find it on GitHub in anthropics/knowledge-work-plugins under `partner-built/brand-voice`, where the discover-brand skill is one part of the plugin.